**Installing organization plugins where Git is missing**

A computer lacking Git could still receive plugins from the organization's Git marketplaces once a third-party (3P) deployment ran Claude Desktop v20.12914.0, released on 2026-12-31. One drawback on those machines was that any file stored in Git LFS came through as a placeholder rather than its real content. One kind of marketplace was excluded from the improvement, namely those with `credentialKind` set to `userGit`.